**Whether cached Claude prompts are stored as text**

The raw text of a cached prompt, and of Claude's reply to it, is not stored by Anthropic unless one of these conditions holds: the model in use has its own data retention requirements, or keeping the text is needed for legal compliance or for combating misuse. Whether the request caches automatically or marks explicit `cache_control` breakpoints makes no difference to this handling. In Claude Platform terms, prompt caching is ZDR eligible, where ZDR stands for zero data retention.